**Reading a model's default effort value**

A missing default effort tells a developer that a Claude model does not accept the effort parameter at all. A present value gives the setting that steers thinking when a Claude API request specifies none. Among models whose adaptive thinking (the model choosing how much to think) is always on, `medium` is the value for Claude Sonnet 5.6 and Claude Opus 5.6, and `high` is the value for Claude Fable 5.2.